**Q: With several analysts on one Archil disk, what stops a stray command from clobbering the EDGAR data or someone else's report?**

Archil's shared mode does. Shared mode is how many sandboxes read one disk at once: the mount is read-only until a path is checked out, and `archil checkout` gives one client exclusive write access to that path.

In the Archil EDGAR demo from anthropics/claude-quickstarts, each session mounts the disk with `archil mount --shared` and then checks out only its own report directory with `archil checkout reports/<session>`. As a result, analysts never block each other, and they cannot overwrite the data or each other's reports. Archil's documentation page on sharing disks, at docs.archil.com/concepts/sharing-disks, covers the model.